`BROWSER` is an environment variable that, on WSL2, lets Claude Code open your Windows browser for login. Set it to that browser's path before starting `claude`. This example points it at Google Chrome:

```bash
export BROWSER="/mnt/c/Program Files/Google/Chrome/Application/chrome.exe"
claude
```

It is useful when no browser opened during an earlier Claude Code login attempt under WSL2, so that one opens the next time.